OpenTelemetry export on Claude Platform sends SDK spans directly from your environment to your exporter. After delivery, the data is held outside Anthropic by the service that you chose, and that service's retention and access controls govern it. The feature, which applies to `/v1/messages`, is not HIPAA eligible, although HIPAA organizations can export metadata. For zero data retention (ZDR), spans share the eligibility of the feature that produces them.